After months of weekly memory cleanups for a fitness-coaching agent, the developer wants to file old jobs away. One attempt comes back with a 400. The jobs are dreams, a research-preview feature of Claude Managed Agents that reorganizes a memory store using past sessions, and archiving them has a precondition. In the Python SDK the call is:

```python
client.beta.dreams.archive(dream.id)
```

It works on dreams in a terminal state, meaning `completed`, `failed` or `canceled`. The rejected dream was still `pending` or `running`, and such a dream must be canceled first with `client.beta.dreams.cancel(dream.id)`.

A successful archive sets `archived_at` and keeps `status` as it was, so an archived failure still reads `failed`. Running the filing script twice is safe, because archiving an already-archived dream is an idempotent no-op.